To get an effective human-agent team going, an organization can put a group of people in one shared channel with Claude, hand everyone the same set of resources, and let them work. What they build will spread on its own, provided Slack's experience is any guide, according to Anthropic's article "Turning conversation into knowledge: how Slack builds human-agent teams." The underlying advice, to start soon but start small, came from Jaime DeLanghe, Chief Product Officer at Slack.